**Checking a fallback chain before sending it**

Not every Claude model can stand in for every other one when the Claude API retries a refusal through server-side fallback (beta). Each requested model has its own list of permitted targets, and a `fallbacks` entry outside that list gets a 400 `invalid_request_error`. To check a planned chain for `claude-opus-5-5`, call `GET /v1/models/claude-opus-5-5` and include the beta `server-side-fallback-2026-07-01`. The list to compare against is the field named `allowed_fallback_models`.